Editing and styling are the two operations named in the slide text tools of one Claude marketplace presentation plugin. The first tool is `createSdkPresentationSlideTextEdit` and the second is `createSdkPresentationSlideTextStyle`. This pair forms part of the Slide group within the 24 tools that the Zoho Show plugin for Claude shows on its listing.